The migration from Claude Enterprise to Claude Desktop on 3P (Claude Desktop on a third-party provider, where the app sends model inference through a provider the organization configures) comes in two parts. The first belongs to the organization, which deploys Claude Desktop on 3P. The second belongs to the users: each person copies their own history into the new setup by running a one-time import on their own computer.